# `inferenceBedrockProfile` for Claude Desktop SSH sessions

`inferenceBedrockProfile` is the Claude Desktop configuration key that holds the name of the AWS profile that the Claude Code engine signs in with in SSH remote sessions on Amazon Bedrock. An administrator sets it first and then sets up the profile on each host, for each user who connects to it. If no name is set and the AWS folder is `~/.aws`, SSH sessions are refused unless a launcher starts Claude Code. Host-profile sign-in needs Claude Desktop 7.37095.0 or later and a Linux or macOS host.